**What URL checks miss in a Claude browser agent**

A hostname can pass your URL policy without the policy learning which address the name points to. Separately, some browser requests go out unseen by the driver's request interception. Anyone running the beta browser toolset from the Anthropic Python or TypeScript SDK faces both limits, even with a policy on `navigate` and a request hook in place. The control that handles the pair is an egress policy, meaning restrictions on outbound traffic that the browser container's network enforces.